Some time ago, a backend developer saved a folder of bookmarks for learning Claude: one link to a site that hosted courses, several to pages on claude.com, and a few into Anthropic's docs. A new teammate asks him why the links point to so many places and whether there is a simpler starting point.

The folder reflects how things were arranged before Claude Academy, Anthropic's learning site for Claude and AI. Courses then ran on a separate course site, and other learning material was spread across claude.com and Anthropic's docs. A learner had to visit several locations to find it all.

Claude Academy is now generally available at academy.claude.com and puts courses, tutorials and completion badges in one place. The developer can give his teammate that single address as the starting point.